A logistics engineer runs an agent whose first step queries a warehouse inventory server. Since an upgrade, the session starts faster, but the slow inventory server is sometimes not ready for the opening request.

Version 0.3.142 of the Claude Agent SDK for TypeScript caused this with a breaking change: MCP (Model Context Protocol) servers began connecting in the background by default. Sessions start immediately, and a slow server reports `status: "pending"` in `init` until it is ready.

He has two fixes. Marking the inventory server `alwaysLoad: true` requires it in turn 1, which suits his case because only that server matters at the start. Alternatively, he can restore the old behavior of waiting up to 5 seconds before the first query:

```
MCP_CONNECTION_NONBLOCKING=0
```